**Task budget: size it generously, set it once**

The task budget on Claude Platform, a token allowance shared across an agent loop and visible to the model, can backfire in two ways. A value that is too tight can lead the model to stop early or to scale the task down to fit. A value that is changed while the task is in progress invalidates the prompt cache. Both point to the same practice: choose a figure above what healthy tasks need before the loop begins, confirm quality on an eval, and leave it alone during the run.